# Pre-update checklist for Claude Desktop v20.24353.0 in third-party deployments

Three changes in Claude Desktop v20.24353.0 (2027-01-05) affected things an organization already had in place: its gateway, its saved variables and its plugin repositories. An administrator of a third-party (3P) deployment can check each of them ahead of the update.

**Check 1: does the gateway redirect model requests?**

* Look for redirects to another host, to another port, or from `http` to `https`.
* Starting with this release, Claude Desktop showed an error in any of those cases.
* If one exists, point the provider's base URL at the final address before updating. `inferenceGatewayBaseUrl` is one such base URL setting.

**Check 2: what is saved under `env` in the Enterprise Admin Console?**

* This check concerns organizations that use the console's Claude Code settings.
* The release made Code sessions follow the variables there that turn features off or that set timeouts and size limits.
* Variables saved in the past began to apply with the update, so read through them beforehand.
* Expect few of them to apply to sessions over SSH or in WSL.

**Check 3: do any plugins keep files in Git LFS?**

* This check concerns plugins from the organization's Git marketplaces.
* After the release, files held in Git LFS reached every computer only as placeholders.
* For each file that a plugin needs, commit it again without Git LFS.
* If the plugin is pinned to a commit, update the pin, so that it refers to a commit with the real file.